After an update, a data analyst named Mei opened Claude Desktop and was asked to allow the address of her team's inference gateway. She had typed the address of the team's configuration server into the app herself, and she wondered whether something had broken.

The prompt was expected. Claude Desktop v1.28929.0 (2026-08-11) put `inferenceGatewayBaseUrl` behind the `trustBootstrapDelivery` consent prompt when the value is delivered by a bootstrap server, the server that supplies remote configuration. Each user is asked once to allow the address, and again if it changes, before it takes effect.

Mei allows the address, and the gateway setting applies. An administrator can spare users the question in two ways: set the bootstrap URL through device management (MDM), or set `trustBootstrapDelivery` to `true`. In either case the prompt does not appear.